`meeting_service_components/meeting_audio_interface.h` is a header of the Zoom Meeting SDK for Windows with an ordering constraint. The Zoom plugin's Windows Meeting SDK skill, in Anthropic's knowledge-work-plugins repository, says it must be included before `meeting_service_components/meeting_participants_ctrl_interface.h`, and that build errors result otherwise. In the skill's include list both come after `<zoom_sdk.h>`:

```cpp
#include <zoom_sdk.h>
#include <meeting_service_components/meeting_audio_interface.h>  // BEFORE participants!
#include <meeting_service_components/meeting_participants_ctrl_interface.h>
```